SEP-2133, the Model Context Protocol (MCP) extensions proposal created 2025-01-21 and now in Final status, separates the release cycle of extensions from that of the core protocol. An extension is an optional addition to the MCP specification, and a new version of one MAY be published without review by the core maintainers. Minor updates, bug fixes and non-breaking enhancements need no new SEP (an MCP proposal document); the maintainers of the extension's repository manage them. SEP-2133 is kept as a historical record of the accepted design, and the current MCP specification holds the authoritative requirements.